# Guided or manual: two ways to set up the OpenShell demo

The demo at `managed-agents/self-hosted-sandboxes/openshell` in anthropics/claude-quickstarts runs Claude Managed Agents sessions on your own hardware. Every session has a separate NVIDIA OpenShell sandbox, and the `policy.yaml` you write confines its tools. Once OpenShell is installed, setup can go either of two ways.

## With Claude Code

```sh
cd managed-agents/self-hosted-sandboxes/openshell
claude "help me set up and run this self-hosted sandbox demo"
```

Claude Code reads `setup-skill.md` and walks you through ten steps, beginning with a host check and ending with a policy for your own agent. Each step comes with the output to expect. The file also has a table showing where OpenShell documents every policy field.

## By hand

```sh
ant apply .
cp .env.example .env
./start.sh
```

Before the last command, mint a key in the Console (Environments, then the environment, then Keys) and set it as `ANTHROPIC_ENVIRONMENT_KEY` in `.env`. The first two commands and the key are one-time setup. `./start.sh` builds the image, polls for sessions, and stays running.

## What `ant apply` does

| File | Role |
|---|---|
| `agents/openshell-demo.md` | The agent: frontmatter is configuration, prose is the system prompt |
| `environments/self-hosted.yaml` | The self-hosted environment |
| `claude-lock.json` | The IDs of what was created |

The command displays its plan and creates both resources only after you approve. Editing the agent file and applying again publishes a new version of the same agent, because the lockfile remembers which resource each file became. The quickstarts repository ignores `claude-lock.json`, as every reader creates their own resources; in your own project, commit it.